A spreadsheet add-on that writes complex formulas runs on `claude-opus-4-7`. Its author would like a Sonnet model to sketch the plan for multi-sheet jobs, but `claude-sonnet-5` gets rejected with `400 invalid_request_error`.

Planning help from a second model comes from the Claude API advisor tool (beta, header `anthropic-beta: advisor-tool-2026-03-01`). The request's `model` is the executor; the tool's `model` is the advisor. A `claude-opus-4-7` or `claude-opus-4-8` executor does not accept `claude-sonnet-5`, `claude-sonnet-4-6`, `claude-haiku-5-5` or `claude-opus-4-6` as advisor.

Two Sonnet models do qualify: `claude-sonnet-5-6` and `claude-sonnet-5-5`. The other accepted advisors are `claude-mythos-5-2`, `claude-fable-5-2`, `claude-mythos-5-1`, `claude-fable-5-1`, `claude-mythos-5`, `claude-fable-5`, `claude-opus-5-6`, `claude-opus-5-5`, `claude-opus-5`, `claude-opus-4-8` and `claude-opus-4-7`.

```json
{
  "model": "claude-opus-4-7",
  "tools": [
    {"type": "advisor_20260301", "name": "advisor", "model": "claude-sonnet-5-5"}
  ]
}
```

An advisor that requires data retention, such as Claude Opus 5.6, also returns a 400 for organizations that don't meet the requirement.